**Q: I have the numbers, but in a different shape than the template wants. Which conversions does the pitch-deck skill list?**

A: The content mapping reference in the Pitch Agent plugin's pitch-deck skill (anthropics/financial-services) names five common transformations for data whose format doesn't match the template. Individual figures become a range, using the minimum and maximum from the sources. A detailed breakdown becomes a summary category. Annual figures become a CAGR (compound annual growth rate), calculated from the endpoints. Absolute values become percentages by calculating share. Finally, figures from multiple sources become a consensus by applying a methodology.